**`tool_use` and `tool_result` entries in chat-form remote sessions**

For some products the Compliance API returns a remote session as the user's chat messages, and such a session can hold the assistant's tool calls whether or not the user saw them. A call is an `assistant` entry with `tool_use` blocks, carrying the arguments the assistant asked for, before any change by the user. Its result is a `user` entry with `tool_result` blocks and `sent_by_user_id` null. Results can include sensitive data and other people's messages.